In the Python SDK, `client.beta.organization.claude_tag.bundles.credentials.create` adds a credential to a Claude Tag Bundle. The Claude Tag API is in beta and available only to Claude Enterprise organizations. The first argument is the Bundle ID, and the returned credential exposes its own ID as `.id`. This call adds an `oauth2_jwt_bearer` credential, reading the key from `private-key.pem`:

```python
from pathlib import Path

import anthropic

client = anthropic.Anthropic()

credential = client.beta.organization.claude_tag.bundles.credentials.create(
    "capp_011CZkZjLP1cWxj5EtMmdgbq",
    display_name="Customer records",
    allowed_hosts=["crm.example.com"],
    auth={
        "type": "oauth2_jwt_bearer",
        "private_key": Path("private-key.pem").read_text(),
        "token_endpoint": "https://login.example.com/oauth2/token",
        "issuer": "crm-client",
        "audience": "https://login.example.com",
    },
)

print(credential.id)
```